**Knowing which agents to re-pause after a restore**

Pauses made after a backup disappear when a self-hosted Claude Managed Agents database is restored, so the record of them has to be taken beforehand. The agents to write down are those with a `status.type` of `paused` or `pausing`. An administrator finds them by going through all pages of this request:

```
GET /v1/agents?include_archived=true
```

When no server is up to answer, bring up the servers of the new release alone, without sandboxes, to get the list. Kubernetes deployments need a second reading, taken right before the servers are stopped.